**`sessions.events.send`**

`send` on session events is the SDK method that delivers events to a session in Claude Managed Agents (beta).

```
client.beta.sessions.events.send    // Python, TypeScript
client.Beta.Sessions.Events.Send    // Go
```

It exists at the session level only. The event resource for threads, `sessions.threads.events`, has `list` and `stream` and nothing for sending. Session threads themselves can be listed, retrieved and archived, but they have no `create`, `update` or `delete` method.